"Brand Guidelines" is Anthropic's example of a custom Claude skill, a directory whose core file, skill.md, gives Claude specialized instructions. The example opens with two pieces of metadata:

```
name: Brand Guidelines
description: Apply Acme Corp brand guidelines to all presentations and documents
```

Below the metadata, the Markdown body is divided into six sections: Overview, Brand Colors, Typography, Logo Usage, When to Apply and Resources. When to Apply lists the outputs that the skill covers, and Resources points to a resources folder holding logo files and font downloads. Skills work on Free, Pro, Max, Ultra, Team and Enterprise plans with code execution enabled.